**The `message` field on a refused activation**

`message` carries the instructions when Anthropic refuses an Amazon S3 bucket's details during activation. This applies to the Admin API request that activates External Storage, Anthropic's record of your bucket for Enterprise Frontier Safeguards customer-owned storage (beta). The refusal can concern the AWS account ID, the bucket name, or the region. In each case the request returns a 400 error, and `error.details.error_code` is absent. Error handling for this request should therefore show or log the `message`, which says what to do.